**Q: With MCP sampling and tools, does the user approve once up front and then everything runs unattended?**

Not in the flow that Model Context Protocol version `2026-07-28` illustrates, which keeps a human in the loop at four points. The client presents the server's initial `sampling/createMessage` request for the user to approve or modify. When the LLM asks for tools, the client shows those calls for review. It then presents the continuation carrying the tool results for approval, and finally shows the LLM's response for approval before returning it to the server. The protocol doesn't mandate a specific interaction model, but a human SHOULD always be able to deny sampling requests. The same version deprecates sampling, and new implementations SHOULD NOT adopt it.